**Can you give me a feel for the kinds of conditions use-case-triage might attach, and who would own them?**

The template table for CONDITIONAL results in the use-case-triage skill (ai-governance-legal plugin, anthropics/claude-for-legal) shows six example requirements with owners:

| Example requirement | Owner |
|---|---|
| AI impact assessment | AI governance counsel |
| Privacy review / PIA | Privacy counsel |
| Human-in-the-loop requirement — no automated decisions | Product |
| Disclosure to affected parties | Product / Legal |
| Specific approved vendor only | Procurement |
| Legal sign-off | GC |

These rows are marked as examples. The required-controls list for an actual AI use case comes from the team's practice profile, the plugin's CLAUDE.md file.